A record in Claude Commerce Agents holds exactly one price, so a product sold by several sellers at different prices is served either as the single offer the business would sell or as one record per offer. Siblings whose differences go beyond option values also need their own records, tied together by an attribute; the entertainment example follows this, and it applies to ticket tiers with distinct sections and fees and to plan tiers with distinct allowances. The anthropics/commerce-agents backend guide lists both cases under "What is not a variant."